A personal scheduling assistant writes the current time into its system prompt on every turn. On Claude Sonnet 5.6, the first message succeeds, but a follow-up that resends the model's earlier reply fails with a 400 error containing "bound to a different conversation".

The request failed the prefix check. Whenever a `thinking` block is sent back to Claude Sonnet 5.6, the Messages API verifies that nothing ahead of that block has changed. The check covers three things: the system prompt, the tools and every earlier message. A refreshed timestamp alters the system prompt, and by default a request that fails the check gets this 400 error.

The developer makes the conversation append-only. The system prompt, tool definitions and past messages stay exactly as first sent, and new information, such as the time, goes into the newest message.